**I'm building my first Zoom Team Chat bot. I figure the `bot_notification` event only covers slash commands, and direct messages arrive as some other event. Is that right?**

No, both arrive as the same event. The Team Chat webhook guide in the partner-built Zoom plugin for Claude says `bot_notification` fires in two situations: when a user sends a message to the bot via a slash command, and when a user sends the bot a direct message. Zoom delivers it as a webhook, meaning an HTTP POST to your Bot Endpoint URL. The guide gives its use case as processing commands, integrating an LLM and sending responses, so this is the handler where your bot reads user input and answers it.